**I'm new to this, so sorry if it's obvious. With Access Transparency on, can Anthropic staff still read our prompts whenever they like, as long as it gets logged?**

No. Access Transparency, the Claude Platform capability that records human views of your data by Anthropic personnel, comes with limits on why access can happen at all. Anthropic personnel access customer content for only two purposes: safety review or incident response.

On top of that, human access takes place only under a reason code that Anthropic has published. The logging is a separate principle that makes this restricted access visible to you: each human view of your retained covered content writes an `anthropic_access` activity to your Compliance API Activity Feed.